The ThunderPhone connector for Claude uses OAuth 2.1 for sign-in, according to ThunderPhone's listing in the Claude marketplace. OAuth 2.1 is an authorization protocol, and the listing says that the access it grants here is scoped. ThunderPhone also states that every tool in the connector is limited to the organization that the user approves.